**How to enable several betas in one Claude API request**

Betas are experimental Claude API features that a request switches on by name. One request can carry several names, and the syntax depends on the tool that sends it. The names `feature1`, `feature2` and `feature3` below are placeholders.

*Over raw HTTP.* Join the names with commas in a single header:

```http
anthropic-beta: feature1,feature2,feature3
```

Repeating the header gives the same result on the Claude API, which reads all `anthropic-beta` headers in a request:

```http
anthropic-beta: feature1
anthropic-beta: feature2
anthropic-beta: feature3
```

*From the CLI.* Either give one `--beta` flag a comma-separated value, as in `--beta feature1,feature2`, or use the flag once per name, as in `--beta feature1 --beta feature2`.

*With a client SDK.* List every name separately:

- Python: `betas=["feature1", "feature2"]`
- TypeScript and Ruby: `betas: ["feature1", "feature2"]`
- PHP: `betas: ['feature1', 'feature2']`
- C#: `Betas = ["feature1", "feature2"]`
- Go: `Betas: []anthropic.AnthropicBeta{"feature1", "feature2"}`
- Java: `.addBeta("feature1").addBeta("feature2")`
- Rust: `.betas(["feature1", "feature2"])`

*Before reusing raw HTTP code elsewhere,* check which header form it uses. Claude Models on Google Cloud (Google managed) looks at only one `anthropic-beta` header and disregards the others, so names placed in the extra headers have no effect. On that platform, the comma-separated single header is the form that activates all of the betas.